# Troubleshooting: a Claude directory domain check did not return `proven`

**Symptom.** The Compliance API feed (`GET /v1/compliance/activities`) shows a `claude_directory_domain_checked` activity whose `result` is something other than `proven`.

**Background.** This activity records a check of whether the organization controls a domain name it added. These names are separate from the organization's email domains. The activity carries `domain`, `method` and `result`. A `method` of `dns_txt` means the check looked for a DNS TXT record for the domain name, and the only other value is `unspecified`.

**Step 1: read `result` precisely.**

- `proven`: the DNS TXT record that proves control was found.
- `not_proven`: the domain's DNS gave a usable answer, and the record was missing from that answer.
- `could_not_check`: no usable answer came back from the domain's DNS. This value says nothing about who controls the domain name, so it should not be treated as `not_proven`.
- `unspecified` is the fourth possible value.

**Step 2: read `proven_after_check`.** This optional field is a boolean or null and tells whether the domain name is proven once the check is over. It can disagree with `result`, as in this excerpt with other fields omitted:

```json
{
  "type": "claude_directory_domain_checked",
  "domain": "example.com",
  "method": "dns_txt",
  "result": "not_proven",
  "proven_after_check": true
}
```

The two fields are consistent. A domain name that an earlier check proved can stay proven when a later check does not find the proof. Here `result` describes what this one check found, while `proven_after_check` describes the domain name's standing afterward.